**Research tasks that scientists bring to Claude**

A lab may need to form hypotheses from multi-source data, summarize the literature with citations or improve a protocol using published work and protocols that already succeeded. It may also need to identify cell populations in single-cell data automatically, design an experiment informed by the literature, or create and interpret figures. Each of these tasks is a common research and discovery use of Claude for Life Sciences.